The anthropics/financial-services repository (Claude for Financial Services) is made of markdown and YAML, and contributions follow a fork, edit and pull request flow. A new skill is added under `plugins/vertical-plugins/<vertical>/skills/`, where `<vertical>` is the vertical plugin it belongs to. The contributor then runs the sync script, which propagates the skill to any agent that bundles it:

```bash
python3 scripts/sync-agent-skills.py
```